`pushMessages` on the TypeScript tool runner (beta) for the Claude API takes over a turn: you supply the conversation entries that the runner would otherwise produce by executing your tools. Here `message` is the assistant message the runner yielded, and `toolResults` holds your own `tool_result` blocks.

```typescript
runner.pushMessages(
  { role: "assistant", content: message.content },
  { role: "user", content: toolResults }
);
```

The tool function is stopped only when `toolResults` has a `tool_result` for every call in that message. Pushing the assistant turn by itself leaves the tools to run as usual. Keep a limit on the number of turns.